**How is the Claude API ramp limit actually calculated? I'd like to plan a traffic increase around it.**

The ramp limit, which caps how fast your organization's token usage on a model can grow, is built from two numbers: your highest per-minute usage of that model in the recent past, and an added amount called the step. Peak plus step is the limit.

In any given minute you can go as far as one step beyond that peak. As your successful usage grows, the peak moves up and the ramp limit follows it. The climb ends once the ramp limit reaches your rate limit for the model. For planning, that means raising traffic minute by minute, a step or less each time.